**How to get replies out to job applicants with the hiring-screener skill**

The hiring-screener skill in Anthropic's Small Business plugin works from the rule that every applicant hears back, in the owner's voice, and only after the owner approves. The steps below follow its instructions to Claude.

**1. Read the shared voice profile.** This comes before any drafting. Corporate HR language from a very small company reads as fake, and candidates pick up on it.

**2. Check for people the owner may know.** An internal or referred candidate calls for a question to the owner before any draft exists, because the owner may prefer to make that call personally. Someone applying a second time should be noted, since that signals real interest the owner will want to hear about.

**3. Write short invitations.** The goal is a time on the calendar; selling the job comes later. State that the candidate is moving forward, describe the interview (who, how long, in person or call), offer two or three specific times, and list anything to bring, such as a license, references or tools.

```
Hi Marcus,

Thanks for applying for the commercial service tech role. I'd like to talk.

It's about 45 minutes with me at the shop on Vernon. Any of these work?
  Tue Jul 29, 8am
  Tue Jul 29, 2pm
  Thu Jul 31, 8am

Bring your 608 card if you have it handy.

Thanks, Ray
```

**4. Move on declines once the decision is real.** The skill's phrase is "Fast beats gentle": a clear no on day three costs far less goodwill than two silent weeks.

**5. Deliver for approval.** Without a mail connector, hand over the grouped list with each message in full and labelled by recipient, ready to paste and send. The skill does not count this as degraded, as the writing and sorting were the work.